A developer at a language school has been asked to add live video lessons to the school's website, and she wants a map of the toolkit before she writes anything. The Zoom plugin, a partner-built Claude plugin in Anthropic's knowledge-work-plugins GitHub repository, carries one. Its video-sdk skill includes an API reference for the Zoom Video SDK for Web that describes the SDK as a hierarchy.

At the top is the `ZoomVideo` module. Beneath it sits `VideoClient`, a singleton, meaning one shared instance. Under the client are a `Stream`, which handles media operations, and a set of feature clients for chat, recording and other features. In practice she gets the client from the module with `ZoomVideo.createClient()`, gets the stream with `getMediaStream()` after joining a session, and reaches chat through a getter such as `getChatClient()`.